**Caching is on. What's next for background agents?**

*Our Claude agents mostly run unattended. Prompt caching is done. Biggest remaining saving that doesn't hurt quality?*

Batching. For agent work that runs with nobody watching, the Batch API on Claude Platform ranks second among the free cost levers, behind only prompt caching. A free lever here means one that lowers spend without touching output quality. Batch requests cost 50% less, and results come back within 24 hours.

Good candidates are evaluation runs, backfills, and scheduled jobs. A recurring run of an issue-triage agent, one that works through bug reports on a schedule, is a typical example of that last kind.